Because AWS Bedrock AgentCore runs on Graviton, a Docker image meant for it must be built for ARM64. That is one of the pitfalls recorded in the CLAUDE.md of the riv2025-long-horizon-coding-agent-demo, an archived repository whose agent builds full-stack apps from GitHub issues on AgentCore. The project's rule is that every `docker build` of the agent image includes `--platform linux/arm64`.